Answers from Claude Opus 4.7 that skim the surface of a complicated question tempt developers to rewrite the prompt. The recommended fix is to let the model spend more tokens by choosing a higher level. Prompt guidance is the fallback for applications that must stay at a low level for latency reasons, and one example is "This task involves multistep reasoning. Think carefully before responding." The level in question is the effort parameter, which a Messages API request carries in `output_config.effort`.